**Q: Kill switch for a Managed Agents workflow run?**

Ask the agent to stop it. In Claude Managed Agents, that is how you stop a workflow run (one background execution of a program the agent wrote to coordinate other agents), and it applies equally to a run you approved and one that started without your approval. Unapproved runs are possible because the agent writes a workflow and starts the run in one turn, with no approval step. To see what was launched, watch the session's event stream for `workflow_run.created`. That event arrives as the run starts and shows the run's name, its description, and its phases, which is enough to decide whether to let it continue. Workflow runs are a beta feature.